Getting compliance to approve AI on a firm's most load-bearing workflows is the takeaway promised by one Code with Claude session from London. According to its description, the talk presents a governance model that lets compliance say yes to that use of AI. The setting is Man Group, a regulated investment firm, and the speaker is Tushara Fernando, in the session "Building signals that trade themselves."